**Trying a new controller version without risking live sessions**

To keep an upgrade away from live Claude Managed Agents sessions on Kubernetes, start on a cluster that is serving none, run the `preflight` check on it, and then try a single session. Two reviews come earlier. One sets the new version's ClusterRoles and bindings beside the current ones. The other searches the release notes for anything that alters `Sandbox`, `SandboxClaim`, `SandboxTemplate` or the controller-managed network policy. This is the procedure for adopting a new version of the Agent Sandbox controller.